**Q: I'm gating a pipeline on the MCP Inspector's Server Card check. Does a warning break the build? Also, `--output report.txt` got rejected, which surprised me.**

Warnings don't fail the run. `--method server-card/check` exits `15`, code `server_card_check_failed`, when any check fails. One example is `Expose-Headers` missing `ETag`, which stops browser clients from revalidating the card. A wrong media type, plain HTTP or a different `Cache-Control` is a warning only. A missing card is skipped and exits `0`, so check the report too.

The `--output` rejection is expected for this method of the MCP Inspector CLI: the report goes to stdout only. Redirect stdout to save it:

```bash
mcp-inspector --cli --method server-card/check https://example.com/mcp/server-card > report.txt
```